Going straight to Anthropic's Verification Portal won't get you signed in if your organization runs on Claude Models on Google Cloud (Anthropic managed) or Claude Platform on AWS, because sign-in has to start from the Console. Three clicks frame the Enterprise Frontier Safeguards (beta) application there: **Open Verification Portal**, followed by sign-in; **Apply** on the **Enterprise Frontier Safeguards** card; and **Start application**. The first button is at https://platform.claude.com/settings/grants, the Grants or Programs page.